**Managing Zoom IM directory groups and members**

Creating an IM directory group in Zoom is POST `/im/groups` (`imGroupCreate`), and GET on that path lists groups (`imGroups`). One group at `/im/groups/{groupId}` is retrieved with GET (`imGroup`), updated with PATCH (`imGroupUpdate`) and deleted with DELETE (`imGroupDelete`). Members are listed by GET and added by POST at `/im/groups/{groupId}/members` (`imGroupMembers`, `imGroupMembersCreate`), and DELETE `/im/groups/{groupId}/members/{memberId}` removes one (`imGroupMembersDelete`). The Zoom plugin's `team-chat.md` reference in anthropics/knowledge-work-plugins places these under the Zoom Team Chat API's IM Groups tag.